**Do I still have to force status check-ins on a timer so users aren't left staring at a silent agent? Moving to Claude Sonnet 5 next sprint.**

Probably not. Throughout long agentic traces, Claude Sonnet 5 gives the user regular, higher-quality progress updates. If your prompt contains scaffolding such as "After every 3 tool calls, summarize progress," try taking it out and see what the model produces without it.

You may find the updates run too long, too short, or cover the wrong things for your product. In that case, describe explicitly in the prompt what an update should look like and supply examples:

```text
Keep progress updates to one sentence naming the finished step and the next one.
Example: "Tests pass for the billing module; starting on invoices."
```